The Flexpa connector for Claude lets users ask about the insurance side of their health records in two areas. Coverage includes their plans, member IDs, group numbers and plan type. Claims and costs includes their medical and pharmacy claims, what they paid, and a spending summary. Both areas appear among the topics in Flexpa's Claude marketplace listing.